Permissions on a Windows user's private key file can change after a failed SSH sign-in in Claude Desktop. The cause is a key file readable by some account other than the user, SYSTEM, or Administrators, which the OpenSSH `ssh` client ignores. Following such a failure, the app narrows the file's access list where that is possible and makes another connection attempt. To see what the list held before the change and what it holds now, read `ssh.log`.